Tomasz manages operations for a bike rental chain. A while ago he built several dashboards with something called Claude Dashboards, and now a colleague tells him that the team uses "Claude Data." He wonders whether this is a separate product and whether he has to block out an afternoon to rebuild his rental charts in it.

He doesn't have to rebuild anything. Claude Data is the current name of the product that was previously called Claude Dashboards, and dashboards made under the old name keep working. Tomasz can keep using his existing dashboards. For new work, he asks Claude in any chat, or opens the "Artifacts" tab and selects "Data." Claude Data is available on Pro, Max, Ultra, Team, and Enterprise plans.